**Starting the Claude Cookbook agent from an image with `CreateSandboxFromImageParams`**

With an image called `research-agent` from the Claude Cookbook's `hosting/Dockerfile`, a short Python script can bring the Claude Agent SDK agent up in a sandbox that serves port 8000 at a URL. The script passes the image name in `CreateSandboxFromImageParams` and then starts the server through `sbx.process.exec`. Attach storage at `/data` if conversations must be kept. These calls belong to Daytona:

```python
from daytona import Daytona, CreateSandboxFromImageParams
sbx = Daytona().create(CreateSandboxFromImageParams(image="research-agent"))
sbx.process.exec("./hosting/entrypoint.sh serve")
```